The Enginy plugin for Claude, a marketplace plugin for B2B prospecting, lists six skills among its contents. They are ai-message-builder, ai-research-builder, ai-snippet-builder, build-targeted-lead-list, campaign-angle-finder and campaign-performance-analyzer. By their descriptions, they handle personalized emails, company research, reusable snippets, lead lists, campaign angles and campaign performance, in that order.